An agent built with the launch-your-agent Claude Code skill gets a close-out or status check covering five things: an overview refresh, a recap of its Claude Managed Agents primitives, a run log, tailored extensions and a hygiene sweep. The main skill hands this off in Phase 4, once its NEXT-DIRECTIONS plan of later versions is final. The skill that takes over reads shared material from `../launch-your-agent/references/` and lives in `.claude/skills/wrap-up/`. It is the companion skill, invoked as:

```
/wrap-up
```